`api_key_ids[]=`, an entry with nothing after the equals sign, makes the API key filter of the Usage and Cost Analytics API (beta) include usage that had no API key. Because the values of one filter combine with OR, the empty entry can sit beside real key IDs. This query fragment matches one key's requests plus keyless usage:

```text
api_key_ids[]=apikey_01Rj2N8SVvo6BePZj99NhmiT&api_key_ids[]=
```